Which calls get an automatic resend to a fallback model after Claude declines them? In the Anthropic SDK, the answer is requests sent through the beta Messages client, provided the refusal-fallback middleware is registered. A PHP developer reaches that client as `$client->beta->messages`. Go and C# code capitalize it as `client.Beta.Messages`, Java uses method calls in `client.beta().messages()`, and languages such as Python and TypeScript write `client.beta.messages`. The trigger is `stop_reason: "refusal"`. Streamed requests are the exception, since the refusal can reach your code without a second send.